Six months into running a translation-workflow agent on its own hosts, a subtitling company finds that its log aggregator holds every command result the agent ever produced. The developer searches Anthropic's settings for a switch that would expire them.

The agent uses a Claude Managed Agents self-hosted sandbox: Anthropic orchestrates the agent loop, and the tools (bash, file operations, code) execute in the company's container. Tool inputs and outputs do travel to Anthropic's control plane so the model can see results. The copies sitting in the company's logs are a separate matter, because Anthropic cannot enforce retention once tool output has reached your infrastructure.

Log retention and redaction are on the operator's list of security duties. The company decides how long its own systems keep tool output and what gets masked, then configures its logging pipeline to match. Per-session work secrets (`ANTHROPIC_WORK_SECRET`) must never be logged at all.